`bedrock-runtime` is the Amazon Bedrock endpoint on which Claude Sonnet 4.6 is offered. It covers two APIs, InvokeModel and Converse. Models there are named with Bedrock-style model IDs, so Claude Sonnet 4.6 is identified as `global.anthropic.claude-sonnet-4-6`. The shorter ID `claude-sonnet-4-6` belongs to the Claude API and the other platforms that serve this legacy model.